A sailing passage planner ships in several languages. Its developer collected the English status lines that Claude streamed over a week and built a lookup table mapping each one to a translation. Lines that match nothing in the table keep turning up.

Those lines are thinking titles, a beta Messages API feature that tells users what Claude is working on while it thinks. A request gets them by streaming, setting `thinking.display` to `"titles"`, and sending the `thinking-display-titles-2026-12-01` header. They are not a fixed vocabulary, and application code should not parse them. Their wording can change, the number of titles can change, and so can the language they are written in. An exact-match table depends on the wording and the language staying put.

The planner should drop the table, show the latest non-empty title as received, and use its own translated indicator until a title arrives.